**Friendlier names for Claude Code's marketplace settings**

Two plugin marketplace settings in Claude Code, `extraKnownMarketplaces` and `strictKnownMarketplaces`, were given easier alternative names in release 2.1.232. Someone writing a settings file on that version or later can use either spelling for each. The alias for `extraKnownMarketplaces` is `additionalMarketplaces`, and the alias for `strictKnownMarketplaces` is `allowedMarketplaces`.